Claude Enterprise organizations, the ones on claude.ai, do not share the role list of Claude Console organizations. Console has `user`, `claude_code_user`, `developer`, `billing` and `admin`, whereas Enterprise defines a set of organization roles of its own. Programmatic assignment is narrow there: through the API, a member of an Enterprise organization can be given `user` or `managed`, and no other role can be assigned that way.